**Smart Recording and Meeting Summary in the Zoom plugin**

Smart Recording and Meeting Summary are two Zoom AI Companion features. The OAuth setup guide for the Zoom MCP (Model Context Protocol) server, part of the partner-built Zoom plugin in Anthropic's knowledge-work-plugins repository, calls them feature prerequisites. The guide ties them to three things: useful semantic meeting search, meeting assets, and transcript-rich recording content. Turning them on is Step 4 of the guide, coming after the app is created, its scopes are set and its tokens are obtained.